Every question to a board-game rules helper includes the same long rulebook. Testing two versions on the Claude API, the developer sees one come out cheaper and faster. After the run order is changed, much of the gap disappears.

Prompt caching is the likely explanation. A request on a warm cache reads repeated content from the cache, while a cold one does not. When one eval variant runs warm and another runs cold, their cost and latency differences are partly an artifact of run order.

The check uses data the API already returns. The response's `usage` block reports input, output, cache-read and cache-write tokens, so the developer records them per row and works out each variant's cache-read share. Any comparison where that share differs materially gets flagged, because the two variants were not measured under comparable conditions.